**Attaching custom data to a Claude API user profile**

*I'd love to tag each profile with our own labels, like plan tier and signup channel. Is there a place for that, and how much can I cram in?*

Use the optional `metadata` parameter of the beta Create User Profile endpoint, `POST /v1/user_profiles`. It attaches free-form key-value data to the profile, within these limits: at most 16 keys, keys up to 64 characters long, and values up to 512 characters long. Values must be non-empty strings, so write a number as a string and leave out a key that has no value.

```json
{
  "metadata": {
    "plan_tier": "team",
    "signup_channel": "referral",
    "seats": "12"
  }
}
```